**How long a silent helper agent is tolerated**

Mei's research tool, written with the TypeScript Agent SDK, delegates work to subagents. She wants to know how long a subagent can go quiet before Claude Code gives up on it, and how to shorten that wait.

The setting is `CLAUDE_ASYNC_AGENT_STALL_TIMEOUT_MS`, the stall watchdog for subagents. Its default depends on the stream watchdog, a separate check that aborts a request whose response body stops streaming:

- With the stream watchdog on, the default is `CLAUDE_STREAM_IDLE_TIMEOUT_MS` plus 5 minutes. That comes to `600000` unless she raises `CLAUDE_STREAM_IDLE_TIMEOUT_MS`.
- With the stream watchdog off, the default is `600000`.
- Before Claude Code v2.1.257, the default was always `600000`.

Mei chooses her own value through the `env` option of `query()`:

```typescript
options: {
  env: { ...process.env, CLAUDE_ASYNC_AGENT_STALL_TIMEOUT_MS: "120000" },
}
```